**We got a setup token for our Claude Enterprise MCP tunnel a while back, then decided to bring our own certificates. The old token is harmless if we just ignore it, right?**

Don't leave it in place. If the tunnel already has a setup token and you use your own certificates, the first job is to revoke that token and check the tunnel's certificate authorities (CAs). A setup token is the Owner-created credential that lets the stack's setup component add a CA to the tunnel. "Your own certificates" covers two options: "Your own CA", where you hand the setup component a CA, and "Your own server certificate", where you issue the proxy's certificate yourself. The rule applies to both. Once the token is revoked and the CAs are checked, carry on with the certificate setup for your Helm deployment.